Four leftover lines stall a code review at a language-tutoring platform. The developer moved the token URL in the identity provider's metadata to a tunnel address, but the entries for signing keys, token inspection, token cancellation, and user profiles still point inside the network. Which should follow?

The team is publishing split metadata for a lesson-plans MCP server behind an MCP tunnel in Claude Enterprise. In this method, each hostname in `/.well-known/oauth-authorization-server` is chosen by who calls it.

- Claude calls any revocation or userinfo endpoint, so both move to the route's tunnel hostname, such as `https://auth.abc123.tunnel.anthropic.com`.
- The MCP server uses `jwks_uri` and any introspection endpoint, so both stay on a hostname that the MCP server can reach. A tunnel hostname accepts connections only from Claude.

After the edits, clients on the platform's own network that read the metadata can't sign in.